# Recipe: decode and sanitize a download's file name in Python

Download file content, part of the Compliance API for Claude Enterprise organizations, names each file in a header shaped like this:

```
Content-Disposition: attachment; filename*=utf-8''<percent-encoded filename>
```

This is the RFC 5987 extended form, and it is used even for plain ASCII names. It is the reason curl's `-J` (`--remote-header-name`) option fails to name these downloads: the option does not read `filename*`, so curl users supply a name with `--output`.

A script has two sources for the name. It can use the `filename` field from the chat messages or from Get file metadata, or it can decode the header. The name is untrusted in both cases and needs three steps before becoming a path: reduce it to its base name, permit only characters that are safe on the filesystem, and refuse it if it begins with `-` or `.`.

```python
import re
from urllib.parse import unquote

def name_from_header(value):
    encoded = value.split("filename*=utf-8''", 1)[1]
    return unquote(encoded, encoding="utf-8")

def safe_name(raw):
    base = raw.replace("\\", "/").rsplit("/", 1)[-1]
    if not re.fullmatch(r"[A-Za-z0-9._ -]+", base):
        raise ValueError("unsafe characters")
    if base[0] in "-.":
        raise ValueError("refused name")
    return base
```

Decoding comes first, so that a percent-encoded slash is visible when the base name is cut. The character set shown is one conservative choice; adjust it to the target filesystem.

Two more headers matter when writing the body. `Transfer-Encoding: chunked` is set on every response. `Content-MD5` holds the MD5 digest of the served bytes in base64, following RFC 1864, so encode the locally computed digest in base64 before comparing.